Lucía is about to open her Python research agent to other departments at a manufacturing firm. Her first draft adds login checks inside the agent's own code, and she hasn't decided where conversations should be stored so that they outlast a restart.

The hosting architecture for Claude Agent SDK agents in the Claude Cookbook guide "Hosting your agent" (May 22, 2026) places both concerns. A caller reaches a gateway first, and the gateway handles authentication, which is not the agent's job. The request then passes through a spawn-or-route step to the agent container, which talks to the Anthropic API. The container persists its sessions, the saved conversations with their prompts, tool calls and results, to `/data`. An orchestrator handles container lifecycle. Lucía moves her login checks out of the agent and into the gateway, and she keeps session transcripts under `/data`.